**Q: Our 2:00 nightly run is missing. All servers were down from 1:30 to 4:00, and nothing started when they came back. Self-hosted Claude Managed Agents. Why?**

The run was too late to qualify. After an outage in which every server is down, only the latest missed run of a scheduled deployment starts, and only if it's less than an hour late. At 4:00, your 2:00 run was two hours late, so it was skipped. A schedule that missed several runs would have started its most recent one at most.

To see what was skipped, search the server's log for this text:

```
skipped a deployment's scheduled runs
```